**Both web tools already have `allowed_domains`. Which permission policy should `web_fetch` and `web_search` get in Managed Agents?**

They get different ones. For `web_fetch` in Claude Managed Agents (beta), use `auto`, so the server evaluates each call, because a fetched URL can carry data to the site it points to.

For `web_search`, the answer depends on what the agent works with. Choose `always_ask`, which holds each call for approval, if it handles data you wouldn't want sent in a search query. Otherwise `always_allow` is the recommendation. The reason is that `allowed_domains` on `web_search` filters the sites that results come from and places no limit on what the query says. The query still reaches the search provider.